**Grouping a session event under a named step**

*First week with spans:* One step of my Java workflow, summarizing issues, sends a session event with the Anthropic Java SDK. I'd like that call to appear under a trace entry named after the step. What's the pattern?

That trace entry is an OpenTelemetry span. Start it with your name for the step, make it the current span, send the event inside the block, and end the span in `finally`:

```java
Span span = tracer.spanBuilder("summarize_issues").startSpan();
try (Scope scope = span.makeCurrent()) {
    // ... send the session event ...
} finally {
    span.end();
}
```

`tracer` is your application's OpenTelemetry tracer. Since the call runs inside `summarize_issues`, that span contains the SDK span, which in turn contains the Claude API span.